**Q: I'm fairly new to using Claude in Slack. A colleague told me that it simply refuses whenever a connector action needs my sign-off. Is that still how it goes, and would everyone in the thread see the request?**

That describes the earlier behavior. Since the Claude Tag release announced on October 14, 2026, when a connector action needs your approval, Claude asks you instead of refusing. The request appears in the Slack thread as a private card with two choices, Allow once and Deny. Other people in the thread don't see the card; they only see that Claude is waiting on you. This change arrived in the same release as beta support for Slack Connect channels.